**Two environment variables that block MCP tasks**

`CLAUDE_CODE_MCP_AUTO_BACKGROUND_MS` at `0` and `CLAUDE_CODE_DISABLE_MCP_TASK_BACKGROUND` at `1` are each a possible cause of trouble with MCP tasks, the long jobs that a Model Context Protocol server runs itself, in Claude Code's VS Code extension and desktop app. The symptoms are that no task row appears while Claude waits on the call, or that the tool fails. Remove the variable, for example from `env` in `settings.json`, and start a new session.